A draft runbook for a real-estate listing writer contains the line `export COMPOSE_FILE=docker-compose.egress.yml`. Its author reasoned that only the additional file needed naming. The stack is self-hosted Claude Managed Agents on Docker Compose, and the runbook covers rolling back an upgrade.

A reviewer should reject that line. When a stack uses extra Compose files, `COMPOSE_FILE` has to list every file, and that includes the base `docker-compose.yml`. For a stack with one extra egress file, the correct form is:

```bash
export COMPOSE_FILE=docker-compose.yml:docker-compose.egress.yml
```

If the directory also has a `docker-compose.override.yml`, it belongs in the list too. The export goes in the terminal where the Compose commands run, before commands such as `docker compose up --build -d`. That terminal also needs `unset ANTHROPIC_BASE_URL ANTHROPIC_API_KEY ANTHROPIC_AUTH_TOKEN`, plus `COMPOSE_PROJECT_NAME` exported if the stack has a custom project name.